**Why setup doesn't run on a `kubectl apply` MCP tunnel install**

An MCP tunnel in Claude Enterprise that is deployed with `kubectl apply` doesn't run the setup component. The reason is its certificate option: `kubectl apply` requires that you supply your own server certificate, and any install using that option goes without setup. Check the certificate option before trying to rerun setup; if it is your own server certificate, setup won't run. The repair instructions behind this apply to research preview tunnels only from release 3.0.0.